**Right content, wrong shape**

A partner at an architecture practice got a draft interview summary from Claude Cowork. It doesn't look like the tidy write-ups her colleagues are used to, and she can't tell which parts deserve the closest check.

Two practices produce a better Cowork draft. The first is to add an example to match: she drops a past write-up she likes into the working folder (the folder on her machine that Cowork reads from and writes to), and Cowork matches its structure and voice. The second is to ask about uncertainty by adding this phrase to her prompt:

```
flag anything you're not confident about
```

Those flags tell her where to look first when she reviews the draft.